`modernize-review`, in the code-modernization plugin for Claude Code, accepts verdicts on business rules typed directly into the request, for example:

```
RULE-004 wrong: it truncates on purpose
```

Such verdicts are recorded as given, and no pop-up appears for those rules. The command also covers a headless run, meaning one with neither the AskUserQuestion tool (which shows the pop-up) nor typed verdicts. In that case it tells Claude not to guess, to leave every rule unreviewed and to say so.